**Agent stopped on a refusal. Scripts still open. Meter off? (Claude Managed Agents, async tools)**

No, it can still be on. In Claude Managed Agents (beta), async tools let the agent make tool calls from short scripts that it writes, and those scripts can stay open after a model refusal or an error stops the agent. Open scripts can keep the session `running`, and session runtime accrues for as long as they work.

Paused scripts are no guarantee either: runtime can also accrue while the server has paused the scripts. So a stopped agent and a stopped meter are separate things in these sessions, and your cost tracking shouldn't treat a refusal or an error as the end of runtime.